**A conversation on a new engineer's first day: Purview labels and Claude**

**Priya:** Our files carry Microsoft Purview Information Protection sensitivity labels, the MIP labels like Confidential. What do I configure so Claude's Compliance API shows them?

**Tomas:** Nothing. It's a beta for Claude Enterprise with no switch, and Purview needs no setup because Anthropic reads the labels from the file. It covers Word, Excel, PowerPoint, and PDF files that members upload to a chat or project. Some organizations don't get labels, such as those on a HIPAA-ready Enterprise plan or with zero data retention.

**Priya:** Where do they turn up for a file someone attaches to a chat?

**Tomas:** In a field called `purview_sensitivity_labels`. Get file metadata can return it, and so can the `files` entries from Get chat messages. The Activity Feed's `claude_file_uploaded` activity can have it too.

**Priya:** And for a file in a project?

**Tomas:** File metadata and chat messages always leave the field absent or `null` for project files. Try the Activity Feed, where `claude_project_file_uploaded` or `claude_project_document_uploaded` might show the label.

**Priya:** Might?

**Tomas:** Some content reaches Claude only as text and has no labels in any of those places. Word and PowerPoint files in a project on claude.ai are one case. Text from Claude connectors is another, and so are Word and PowerPoint files in a chat with code execution off.

**Priya:** Can I use that field to stop an upload?

**Tomas:** The Compliance API gives you the labels a file had when it was uploaded. Allowing or denying uploads by label is the job of label checks in Inference hooks.